Gym workout logs typed in plain language get converted to JSON by a fitness tracker. Its OpenAI SDK request asks loosely for a JSON object, and the Claude trial stops at a 400 error.

Through the OpenAI SDK compatibility layer for the Claude API, `response_format` takes a single form: `json_schema` with `strict: true`. Values such as `json_object` and `text`, and anything else, return a 400 error. The developer therefore writes a schema for a workout entry, and that schema must respect the JSON Schema limitations of structured outputs.

Explanatory text needs the right home. The layer ignores `response_format.json_schema.description`, so a note like "One entry per exercise" belongs in a `description` inside `schema`. If a response ends with `finish_reason: "length"`, the JSON can be cut short or absent; discard it and resend with a higher `max_tokens` or `max_completion_tokens`.